The types for async tools ship in the latest version of the Anthropic SDK, so an application that uses this Claude Messages API feature should be on that version. They cover two things: the `status` field of a `tool_result` block, and the wait tool. In JSON these look like this:

```json
{ "type": "tool_result", "tool_use_id": "toolu_01", "content": "Started job 12. The tests are still running.", "status": "running" }
```

```json
{ "type": "wait_20261101", "name": "wait" }
```

A coding assistant that finds the types missing from the installed SDK should ask the user before upgrading it.